**Q: I'm writing a struct to decode the response after archiving a deployment. What top-level keys should I plan for?**

The Claude API's Archive Deployment endpoint (`POST /v1/deployments/{deployment_id}/archive`, Managed Agents beta) returns a `BetaManagedAgentsDeployment` object. Anthropic's example response has these 18 top-level fields:

- Identity and labels: `id`, `type`, `name`, `description`, `metadata`
- What the deployment binds: `agent`, `environment_id`, `vault_ids`, `initial_events`, `schedule`, `resources`
- State: `status`, `paused_reason`
- Timestamps: `created_at`, `updated_at`, `archived_at`
- Other settings: `async_tools`, `budget`

The `type` field holds the value `"deployment"`. Allow for nulls, since `archived_at` and `paused_reason` are both `null` in that example. The list reflects an example response, so treat it as a guide to the shape.